**What's the actual risk of running a multi-tenant app on the Claude API with no user profiles?** We've shipped without them so far and tag each call with our own customer string.

**Answer:** The risk is shared exposure. Anthropic runs automated safety classifiers over API traffic, and without user profiles every tenant's requests arrive under your organization. One end customer can then trigger an enforcement action, such as a restriction or a ban, that applies to the whole organization. If your customer string travels in `metadata.user_id`, note that this field is free text, and in that setup it is the most that separates one tenant's requests from another's. A user profile, a record you create for each end customer, gives enforcement a narrower target.